**Walkthrough: one bug's path through Sentry's Seer-to-PR workflow**

Sentry built automation that carries a bug from detection to a merge-ready pull request (PR). It joins Seer, Sentry's AI debugging agent, to Claude Managed Agents, a suite of composable APIs for building and deploying cloud-hosted agents at scale. Sentry did not have to write a custom agent runtime from scratch. A single issue moves through these steps:

1. **Detection.** An issue is detected, which starts the workflow.
2. **Analysis.** Seer queries source code and telemetry, drawing on Sentry's errors, logs, spans and metrics, to build a comprehensive root cause analysis.
3. **Handoff.** With a diagnosis ready, Seer passes it to a Claude agent running on Managed Agents.
4. **Fix.** The Claude agent plans a solution, implements the code change and creates a pull request.
5. **Review.** The developer reviews the fix instead of writing it, and can test and merge the pull request.

Seer works in two modes. In the background it finds root causes and fixes for the most actionable bugs, and it also helps developers in real time. The same Managed Agents infrastructure supports both.

Step 3 is where Sentry concentrated its own engineering. Indragie Karunaratne, Senior Director of Engineering, AI/ML at Sentry, said the company chose Managed Agents because it provides a secure, fully managed agent runtime. That let the team work on a seamless developer experience around the handoff between Seer's diagnosis and the coding agent rather than on generic agent infrastructure.